A market-research tool changes the model name in an otherwise working Claude API request. Its organization already has a legacy zero data retention (Legacy ZDR) arrangement. The call comes back as a 400 `invalid_request_error`:

```text
In order to access this model, your organization or workspace must have data retention enabled.
```

The developer starts checking the JSON for typos, but the message concerns account settings. Certain Claude models require 30-day data retention, and the API returns this error when a Legacy ZDR arrangement does not cover the model being called. For Claude Mythos models, the same condition appears as a 404 `not_found_error`.

Calling from a workspace with 30-day retention enabled allows use of the model with retention. Other routes preserve zero retention, including picking a model with no retention requirement, such as Claude Opus 5.5.